Calls is a line in the Infor M3 version of the Claude for Manufacturing plugin's ERP scope section, recording the status of M3 calls. Its sample lists seven as answering (MMS200MI, MMS060MI, PMS100MI, OIS100MI head, MWS411MI, PPS200MI and CRS620MI) and marks two as not used (MMS200MI_GetItmPrice and OIS100MI_SearchQuotation).

```markdown
- **Calls:** MMS200MI, MMS060MI, PMS100MI, OIS100MI head, MWS411MI, PPS200MI,
  CRS620MI - answer. MMS200MI_GetItmPrice, OIS100MI_SearchQuotation - not used
```